**The fallback model rejects a setting my first request used. Is the credit gone?**

*I've been told any change to the retry voids the token, so this looks like a dead end.*

The token survives this case. Under fallback credit (beta, header `fallback-credit-2026-07-01`), a retry normally has to match the refused request. The exception arises when the fallback model doesn't accept settings that the refused request used. The Claude API then tells you which ones to drop:

```text
fallback_credit_token: {fields} must be omitted from the retry to redeem the token
```

`{fields}` is replaced by the field names. Remove those fields, leave the rest of the request as it was, and resend with the same token. The token expires after 5 minutes.